**When a newer approval ends an older OAuth connection**

A member can approve an OAuth app that already holds a connection (a consent given earlier), and that newer approval of the same app can end the earlier connection. The Claude API's compliance activity list, `GET /v1/compliance/activities`, attributes the revocation to the approving member by naming them as the `actor`. To recognize this case, look for a `platform_oauth_connection_revoked` record whose `reason` is `"superseded"`.